A workbook containing #REF!, #VALUE!, #DIV/0! or #N/A fails validation, and so does one that shows a year as 2,024 instead of 2024. The same round of review looks for hardcoded values where formulas belong, tests whether subtotals and totals add up, and spot-checks samples to confirm that each number traces to a cited document, URL or server. These are the data accuracy checks that Claude is instructed to run under datapack-builder, a skill in Anthropic's investment-banking plugin (financial-services GitHub repository).